**Questions and answers: the limits of Claude's role in the On-Call Kit**

These answers follow `templates/ONCALL.md`, the policy template in Anthropic's On-Call Kit (anthropics/oncall-kit).

**Can Claude apply a fix?** No. The read-only guarantee begins, "This agent never changes the state of any monitored system", and assigns all mitigation to humans. No allowlist exists; the guarantee is written down so that every reader of the policy knows the contract.

**What can it produce?** The list is closed: messages in the channel; entries in `lessons.md`, `paging-log.md` and `eval/shadow-log.md`; updates to the bound weather report page, only if the team opted in; proposed diffs as PRs; and pages, where a pager is bound.

**How many pages go out if two serious problems appear together?** Two page-severity findings mean two pages and two log entries. The exception is when correlation in triage step 3b shows one cause, and then a single page names both symptoms.

**What does an alert-rule proposal look like?** It is ready to paste into the team's alerting tool, as monitor JSON, Terraform, PromQL or UI steps. Prose is not accepted.

**Who installs the rule?** By default a human pastes what Claude drafted, which keeps the kit fully read-only. A team may opt in to the alert-editor extension, under which Claude may create new rules once each is approved in the channel. Existing rules can't be modified, deleted or silenced. Each write goes into `lessons.md`, and `STACK.md` notes the credential.

**What happens when Slack is unavailable?** That case belongs to humans, because Claude can't help there. The team writes an out-of-band note ahead of any outage, naming where it will coordinate, such as the pager's own incident notes and a video-call bridge.